`git clean` is denied "with special prejudice" in the Claude Code Migration Kit, Anthropic's starter kit for large-scale language migrations. The reason lies in how the kit's process handles translated outputs: they are untracked files until the batch commit. That makes `git clean` the single most destructive command for a fan-out, the stage in which work is spread across many parallel agents.